**Regional pricing, migrations, and enterprise customers through an agent**

Setting up regional pricing, handling migrations as a pricing model evolves, and bringing on an enterprise customer with custom pricing and manual invoicing are all jobs that an agent can do for a Paddle user, by the account of Paddle's Claude marketplace listing. Building the pricing model in the first place is covered too. The agent does this work after connecting over HTTPS to the Paddle MCP (Model Context Protocol) server.